**Q: I'm new to this. We often have several near-identical bedrooms on a job, and I think the Verisk XactRestore plugin has a tool for copying a room. Is that correct, and what else is there for rooms?**

Correct: the tool is named `DuplicateEstimateRoomOrArea`. It is one of five tools for estimate rooms and areas in Verisk XactRestore, the Claude marketplace plugin that connects Claude to Verisk's XactRestore. The other four are:

- `SearchEstimateGroupsRoomsAreas`
- `CreateEstimateRoomOrArea`
- `UpdateEstimateRoomOrArea`
- `ArchiveEstimateRoomsOrAreas`

By their names, the five cover searching, creating, updating, duplicating and archiving. The plugin is designed for natural-language estimating, so restoration and remodeling professionals describe the work to be done, and creating rooms is one of the abilities the listing gives Claude.